Deterministic, auditable workflows are the means by which one Claude Marketplace product says it handles just-in-time access along with employee onboarding and offboarding. The listing groups these under the heading "Automate access and employee lifecycle." The product is Serval, an AI-native service management platform powered by Claude and built around AI agents for IT and enterprise service teams.